# Worked example: reading the response to a canceled dream

A developer calls `POST /v1/dreams/{dream_id}/cancel` in the Claude API's Dreams API (research preview) and gets a 200 response. The body is a `BetaDream` object, which describes a dream, an asynchronous job that writes a reorganized version of a memory store. Here is part of a sample response with placeholder values:

```json
{
  "inputs": [{"memory_store_id": "x", "type": "memory_store"}],
  "output_behavior": {"type": "create_new"},
  "outputs": [{"memory_store_id": "memory_store_id", "type": "memory_store"}],
  "type": "dream",
  "usage": {
    "cache_creation_input_tokens": 0,
    "cache_read_input_tokens": 0,
    "input_tokens": 0,
    "output_tokens": 0
  }
}
```

The `type` value `"dream"` identifies the object. Both `inputs` and `outputs` are arrays, and each entry here pairs a `memory_store_id` with the type `memory_store`.

Next comes `output_behavior`, which is `{"type": "create_new"}` in this sample. A dream's default is to put its result in a new memory store without modifying the input store. Had the dream been set to `update_existing`, the input memory store would have been the place where its result is written.

The `usage` block has four counters: input tokens, output tokens, cache creation input tokens and cache read input tokens. The developer shouldn't record them as totals yet, because `usage` can keep changing after the cancel response.

The rest of the object, not shown above, consists of `id`, `status`, `instructions`, `session_id`, the timestamps `created_at`, `ended_at` and `archived_at`, an `error` object with `message` and `type`, and a `model` object with `id` and `speed`.